Sharing was not yet possible, most health and finance connectors were unsupported, and a first attempt might not come out right. Those were the limitations Anthropic stated on December 14, 2026 for the custom iPhone, iPad, and Android Home Screen widgets that Claude builds on request. Anthropic tied the warning about first attempts to the fact that Claude widgets were still in beta at that date.